**A contractor who belongs to two organizations**

Tomás, a contract engineer, works for two clients from one laptop. The administrator at the first client notices that his sessions stopped appearing in her usage records, although he says he's still coding every day.

One explanation is the organization that he signed in to. Both clients manage Claude Code in the terminal from the Enterprise Admin Console. On a computer with no managed settings, a developer can sign in to another organization that's set up this way. That organization's settings then apply in place of the first client's, and that includes its OpenTelemetry collector, the service that receives Claude Code's metrics and logs.

To limit this, the administrator sets `forceLoginOrgUUID` or `allowedAdminConsoleOrgUUIDs` in the computer's managed settings so that they name her organization. Either key covers this case. The `forceLoginOrgUUID` check runs on the developer's computer and isn't a security boundary.